**This analysis ran out of memory** is a message that the Claude desktop app can show during Claude Science (beta) work. Respond by selecting the button that raises the memory limit, for example **Raise limit to 12 GB**, and following the steps. Be aware that applying the new limit stops any jobs that are running.